The filter `off,anthropic=debug` limits log output to the targets of the Anthropic Rust SDK (the `anthropic` crate, public beta) and leaves other crates out.

```text
off,anthropic=debug
```

It matters because the SDK's redaction covers only its own targets: `anthropic`, `anthropic::http`, `anthropic::http::body` and `anthropic::credentials`. Logs from other crates can show credentials, most of all at the `trace` level, and should be excluded wherever the logs are shared.